An IT administrator at a design agency, Elena, has a terminal, an API key and a webhook ID. She wants a quick look at a company-level webhook and has no wish to write a program for it.

One curl command against the Claude API does the job. Get Organization Webhook Endpoint retrieves a webhook endpoint that belongs to the organization rather than a workspace. Elena sets `WEBHOOK_ENDPOINT_ID` to the ID and `ANTHROPIC_API_KEY` to her key, then runs:

```bash
curl https://api.anthropic.com/v1/organizations/webhooks/$WEBHOOK_ENDPOINT_ID \
    -H 'anthropic-version: 2026-10-21' \
    -H 'anthropic-beta: webhooks-2026-10-07' \
    -H "Authorization: Bearer $ANTHROPIC_API_KEY"
```

A 200 response returns the `BetaOrganizationWebhookEndpoint` object as JSON. The beta header is mandatory, and omitting it yields `404`. The same status appears until Anthropic turns organization webhook endpoints on for her organization. This beta feature is not available to organizations with HIPAA readiness enabled.